A team building a warehouse inventory assistant has an organization that Anthropic limited to billing customers. The developer copied a create call that sends only a name and a `reference_id`, and now she can't charge the resulting customer record for requests.

The missing piece is `access_type`. In Linked billing, a beta feature of the Claude API, each customer is represented by a user profile. When Anthropic has limited an organization to billing customers, the request that creates the profile must also send this field:

```
"access_type": "passthrough"
```

A profile without it can't be billed by such an organization. She adds the field to the create request for all new warehouse customers, alongside the name and `reference_id`. For the profile she already made, creating another is the wrong repair: she updates that existing profile's `access_type` instead.